**Sorting server names into safe, broken, and untested**

An event-ticketing team names each MCP server that its assistant reaches through the MCP connector. One developer used the address of a test machine, `localhost:8080`, as a name. Others typed whatever seemed descriptive, including names with spaces or accented letters. All of it worked on Claude Sonnet 5.5, and the team wants to know what survives the move to Claude Sonnet 5.6.

Claude Sonnet 5.6 returns a 400 error for some server names that Claude Sonnet 5.5 accepts. The team's names fall into three groups:

- `localhost:8080` fails, because it contains a colon.
- Short names made of ASCII letters, digits, hyphens, and underscores, such as `seat-map_2`, need no change.
- Any other name should be tested against Claude Sonnet 5.6.

Wherever the API rejects a name, the server must be renamed.